**Merging two wiki articles**

A children's book app keeps two wiki articles on changing management secrets, one written by the team using `platform.claude.com` and one by the team using `claude.ai`. The articles have drifted apart, and a new hire wants to know which one to trust.

Both describe replacing an Admin API key, the credential for APIs that manage and report on an organization. One procedure covers the Console kind and the Enterprise kind:

1. **Create a new key**, using the creation steps for that type of organization.
2. **Switch your program to the new key**, and check that its calls succeed.
3. **Delete the old key.**

The merged article needs branches only for the creation steps and the deletion page. Console keys are deleted on the **Admin keys** page in the Claude Console, and Enterprise keys on the API settings page in claude.ai. Keys that read other organizations follow the Centralized Management rules.